**Q: I've run support teams for years, and most bots I've seen just deflect easy questions. Is Assembled's AI product more of the same?**

Not by Anthropic's account. Its guide "Building effective AI agents" says Assembled uses Claude to power its Assist platform, and that the approach focuses on resolving complex Tier 2+ issues rather than just deflecting simple queries. The guide files it under AI-enhanced human support coordination. It reports three results for Assist: a 20% increase in customer satisfaction while support spend went down, a reduction in escalations of over 50%, and an improvement of more than 30% in cases solved per hour.